**Case study: reporting two open tabs from a browser driver**

Imagine a session in which the browser has two tabs open, `t1` on `example.com` and `t2` on `iana.org`, with `t2` in front. The driver has to describe that situation in its state report, which every driver for Claude's browser toolset needs. The toolset class is in beta in the Python and TypeScript SDKs.

The driver here is `MyBrowser`, a subclass of `BetaAbstractBrowserToolset20260801`. Apart from the report, it implements only `navigate`, `screenshot`, `left_click` and `close`. It keeps a `backend`, your own wrapper around a library such as Playwright, so `tabs()`, `active` and the drain method below are names from that wrapper.

A Python driver supplies the report by defining a method:

```python
def _browser_state(self, context: BetaToolsetCallContext) -> BetaBrowserState:
    return BetaBrowserState(
        tabs=[
            BetaBrowserStateTabEntryParam(
                tab_id=tab.id,
                title=tab.title,
                url=tab.url,
                active=tab.id == self.backend.active,
            )
            for tab in self.backend.tabs()
        ],
        state_changes=self.backend.drain_changes(),
    )
```

A TypeScript driver supplies it as a function passed to `super()` in the constructor, next to the other toolset `options` that the constructor received:

```typescript
super({
  ...options,
  browserState: () => ({
    tabs: backend.tabs().map((tab) => ({
      tab_id: tab.id,
      title: tab.title,
      url: tab.url,
      active: tab.id === backend.active
    })),
    state_changes: backend.drainChanges()
  })
});
```

For the session above, both versions produce two entries in `tabs`, because the list covers every open tab. Each entry carries four fields: `tab_id`, `title`, `url` and `active`. The comparison with the backend's active tab makes `active` false for `t1` and true for `t2`. The second part, `state_changes`, holds what changed since the last report, which is why the code drains the backend's pending changes.